Between haircuts, Luis keeps stopping to answer calls from people who want an appointment. He would rather have them choose a time on his salon's website, and he wants to hear about each appointment when it is made.

The WeInc connector for Claude can add an online booking section to a WeInc site. The section carries the services and opening hours of the business, so Luis asks in the chat for one with his salon's services and hours. As the owner, he is emailed about each booking. Visitors who book get a confirmation and a reminder.

One limit matters for his planning: no payment is taken through the booking section. It reserves the appointment, and Luis has to collect the money for the haircut some other way.